**"Are you still there?" gets no reply during a render**

Customers of a kitchen design service ask an assistant, built on Claude Managed Agents, for a 3D render of their layout. The render tool takes minutes. Meanwhile they type questions about countertop materials and hear nothing, so the developer suspects a dropped connection.

The connection isn't the cause. An ordinary tool call in Managed Agents holds up the agent until its result arrives, and during that time the agent can't answer the user or do any other work.

Async tools lift that restriction. A script waits for the render instead of the agent, so the countertop conversation can continue. Create the session with `async_tools` set to `{"type": "enabled"}` and send the beta header `managed-agents-2026-04-01`. The feature is in beta on select models, and the client must answer every call that waits on it when the call's event arrives.